**Generic message transforms after `@anthropic-ai/sdk` 1.0.0**

A utility that walks a Claude conversation and swaps each message's content blocks could once treat every role alike. In the Anthropic TypeScript SDK v1 that needs a branch, because a system message accepts narrower content than the other roles. Reading `clear_at` or `output_config` needs the same care. The required step is a check on `role`:

```typescript
// Before
const copy: Anthropic.MessageParam = { ...message, content: blocks };

// After
const copy: Anthropic.MessageParam =
  message.role === "system" ? message : { ...message, content: blocks };
```